**The `priority` field on a user message (TypeScript Agent SDK)**

`priority` is a field on a user message in the TypeScript Claude Agent SDK. Setting it chooses when Claude reads a message that your application pushes while a response is in progress. It applies to streaming input, where `query()` takes an async generator of `SDKUserMessage` objects as its `prompt` and the session stays open for more messages. The field matters because messages pushed to that generator during a response can share one response instead of each getting their own.